**`jwt.decode` in an MCP Python token verifier**

`jwt.decode`, from PyJWT, checks the signature, issuer, audience, and lifetime of a JWT access token for a Model Context Protocol (MCP) server built with the Python SDK. `signing_key` is the key retrieved from the authorization server. Change `RS256` if the authorization server signs with another algorithm; its published keys must then have an `alg` value. Change `audience` if that server puts its own identifier in `aud`.

```python
ISSUER = "https://auth.example.com"
MCP_SERVER_URL = "http://localhost:3000/mcp"

claims = jwt.decode(
    token,
    signing_key,
    algorithms=["RS256"],
    issuer=ISSUER,
    audience=MCP_SERVER_URL,
    leeway=30,
    options={"require": ["exp"]},
)
```